# Questions and answers on user reports from a Zoom Video SDK web app

These answers follow the troubleshooting guide for the Zoom Video SDK for web in the Zoom plugin for Claude, found in the anthropics/knowledge-work-plugins repository.

**A Safari user cannot share their screen. Why?**
Screen sharing on Safari requires macOS 15+. Otherwise the user should switch to Chrome or Firefox.

**Can Safari users blur or replace their background?**
No. Virtual background is unsupported on Safari and blur is not available, so an alternative is needed. For some Safari audio issues, the remedy is enabling `patchJsMedia: true`.

**What should be expected on phones?**
Mobile browsers have limited screen sharing, so desktop is the place to share from. Performance issues are handled by lowering video quality, and switching cameras uses the `MobileVideoFacingMode` enum.

**Video stays at 360p even though the app passed `{ hd: true }`. What is wrong?**
The browser may not support HD, SharedArrayBuffer may be missing, or the network may be the limit. The recommended code calls `stream.startVideo({ hd: true })` only after `stream.isSupportHDVideo()` returns true, and falls back to `stream.startVideo()` with no options.

**Which error types suggest a connection problem?**
`OPERATION_TIMEOUT` is a timeout, commonly on a slow connection. `INTERNAL_ERROR` means the service is unavailable, commonly from network issues.

**And what about `INVALID_OPERATION` or `INSUFFICIENT_PRIVILEGES`?**
The first marks a duplicated operation, such as the same method called twice. The second means the action needs host or manager rights and the caller is not authorized.